An environmental consultant checks the main federal contract listing faithfully, yet a colleague mentioned an opening days before it appeared there. He wonders what he is missing.

The grant-rfp-writer skill in Anthropic's Small Business plugin has a likely explanation. According to its reference file `opportunity_sources.md`, several agencies post opportunities outside or ahead of SAM.gov, which the file describes as the central federal contract opportunity system. A business that watches only SAM.gov can therefore see some notices late and miss others.

The file's advice is to check agency-specific portals directly. It limits the effort, though: the direct check is worth doing for the two or three agencies that matter to the organization. The consultant would identify the two or three agencies most relevant to his firm and visit their own portals in addition to searching SAM.gov.